**Platform Zero Data Retention terms: who, where and when**

The **Platform Zero Data Retention terms** must be accepted before your company receives Anthropic's eligibility list, used to check which end customers (your own customers) qualify for zero data retention (ZDR). The person who accepts is an admin of the organization that creates your user profiles. The place is **Programs** in the Verification Portal. Timing needs care: premature acceptance can give ZDR to end customers who aren't eligible, so read how to separate eligible traffic beforehand.